Consultants at a mid-sized advisory firm are inventive, and the transformation lead wants them swapping their Claude workflows with the colleague at the next desk. She also wants a knowledgeable person to choose what becomes the team standard.

"Guided creation" is the governance posture for this middle ground. Users create personal skills, which are instructions for a task, and share those skills and their own plugins (bundles of skills and connectors) with peers. Sharing from a user to the whole organization stays disabled. Champions, the enthusiastic adopters in each department, review the skills and promote the best ones to team plugins.

In Claude's Organization settings, with the policy options under Plugins & skills (Policy tab), the values are:

- Skills: On
- User-created skills: On
- Skill sharing: On
- Publishing: Off